# Worked example: reading a `left_click_drag` tool use block

In the Claude beta Messages API, a call to the browser toolset's `left_click_drag` action has the shape of a `BetaBrowserLeftClickDragToolUseBlock`. This one uses illustrative values:

```json
{
  "type": "tool_use",
  "id": "call_01",
  "name": "left_click_drag",
  "toolset_name": "browser",
  "input": {
    "from": { "type": "coordinate", "x": 120, "y": 300 },
    "target": { "type": "coordinate", "x": 480, "y": 300 }
  }
}
```

**The outer fields.** `type` is `"tool_use"`, `name` repeats the action's name, and `toolset_name` is `"browser"`. The `id` is a string that matches `^[a-zA-Z0-9_-]+$`, and `call_01` qualifies because it contains only letters, digits and an underscore. Blocks for `left_click`, `left_mouse_down` and `left_mouse_up` have the same outer fields, each with its own `name` and its own kind of `input`.

**The input.** This is a `BetaBrowserLeftClickDragInput`, which means a press at `from`, a drag to `target`, and a release. Both points have to be coordinate targets, so an element reference would not be valid in either position.

**The points.** Each is a `BetaBrowserCoordinateTarget`, measured in viewport pixels, the same frame as a full-viewport screenshot. `x` counts pixels from the left edge of the viewport and `y` counts pixels from the top edge, and neither may be below 0. Here the press lands 120 pixels from the left and 300 from the top. The drag ends 360 pixels further right at the same height.

**What the example omits.** The block can also include `caller`, an optional field of type `BetaToolUseCaller`. It identifies the party that invoked the tool call, which is either the model directly or a server tool acting on the model's behalf.